**A colleague's upgrade notes end with the command below. I'm fairly new to Python. What does it prove, and is `httpx2` a typo?**

```bash
python -c "import anthropic, httpx2; print(anthropic.__version__)"
```

The name is correct. `httpx2` is the maintained fork of `httpx`, and the `anthropic` Python SDK 1.x uses it as its HTTP layer.

The command checks an environment where 1.x has been installed. It imports both `anthropic` and `httpx2`, so it only gets as far as printing if both load, and then it prints the SDK version so you can see that it is a 1.x release. It says nothing about your own code; for that, run `python -m compileall -q <scope>` and your type checker.